The Discovery call entry in the call-types guide, a reference file of the Common Room plugin's call-prep skill, sets a three-part structure for talking points: "Signal -> question -> how you might help". A talking point opens with a signal, follows it with a question, and closes with how the seller might help. The pattern fits the rest of the Discovery prep, which calls for open-ended questions tied to the signals that triggered the meeting.